**Q: Skill's drafted from the single agent loop kit template. What has to be filled in before it ships?**

Four items, kept in an HTML comment at the end of the skill template in Anthropic's anthropics/single-agent-loop-kit repository:

```markdown
<!--
Before this ships:
- Owner (a named person):
- Eval that covers it (path):
- With and without test: score with the skill ___, without ___. If they match, delete the skill.
- Came from subagent / prompt (path at the commit before the fold):
-->
```

The owner is a named person. The eval entry gives the path of the eval covering the skill, and the test entry records the scores with and without it. The last item names the subagent or prompt the skill came from, by its path at the commit before the fold, the step where the kit turns a subagent into a skill and tools in the main agent.